**We don't have a compaction feature. Can I skip reviewing history management when adopting Claude Haiku 5.5?**

Review it anyway, because history gets rewritten under other names. Claude Haiku 5.5 has preserved thinking, so the Claude API checks each `thinking` block against the messages that preceded it, and any path that shortens, summarizes, reorders or rewrites sent messages is an edit. Read your code for sliding windows, keep-last-N logic, client-side summaries, "micro-compaction" that trims old tool results, caps that drop media, and the recovery branch that cuts context after a context-length error. That last one runs only after an error, so it is easy to forget. The API's own threshold compaction and context editing never count as edits, since the check compares the conversation as you sent it.